**Our Claude Managed Agents agents have versions. When I open a session in Ruby, can I say which version I mean, and give the session a readable label?**

Yes to both. Pass `agent:` as a typed hash, which names the agent's ID together with its version. The label is the `title:` string, and the same call also accepts `async_tools: {type: "enabled"}`.

```ruby
session = client.beta.sessions.create(
  agent: {type: "agent", id: agent.id, version: agent.version},
  environment_id: environment.id,
  async_tools: {type: "enabled"},
  title: "Quickstart session"
)
puts "Session ID: #{session.id}"
```

Here `agent` is the object that `client.beta.agents.create` returned, and `environment` is one created earlier. A shorter form, `agent: agent.id`, is accepted too, but only the hash carries a `version` field.